**Q: Our admins won't switch off the domain allowlist and flip it back for each EFS apply. Can we name the individual accounts on that project instead?**

Yes, but through a different constraint. `constraints/iam.allowedPolicyMemberDomains` accepts whole organizations only, so single service accounts have no place in it. For customer-owned storage on Google Cloud under Enterprise Frontier Safeguards (EFS, in beta), do this on the bucket's project:

1. Enforce `constraints/iam.managed.allowedPolicyMembers`, listing your own organization together with the required accounts (Anthropic's seven `anthropic-efs-*` accounts and the project's Cloud Storage service agent), each account written with `serviceAccount:` first.
2. Then override `constraints/iam.allowedPolicyMemberDomains`.

Remember to include your own organization in the first list, and allow up to 15 minutes for the changes to take effect.